A fallback request is the re-run that happens when a safety classifier blocks a message to Claude Sonnet 5.6 or Sonnet 5.5 and the chat moves to another model. For users with automatic model switching turned on, the response from that fallback carries its own charge, separate from the blocked attempt. Its price follows the rates of the model that actually answered. If a Sonnet 5.6 chat falls back to Claude Sonnet 5, for example, the fallback response is billed at Sonnet 5's rates.